`CLAUDE_CODE_MAX_SUBAGENT_SPAWN_DEPTH` is the Claude Code environment variable that controls how deeply subagents can spawn nested subagents. Version 2.1.217 (July 21, 2026) stopped nested spawning by default and named this variable as the way to allow deeper nesting. Version 2.1.219 (July 24, 2026) then raised the default depth from 1 to 3. A value of 1 disabled nesting:

```
CLAUDE_CODE_MAX_SUBAGENT_SPAWN_DEPTH=1
```